While preparing settings for a browser agent, a backend developer named Idris has two worries. Must he list every action even if he only wants to change one? And what happens if he misspells an action's name?

For `browser_toolset_20260801` in the Claude beta Messages API, per-tool settings live in `BetaBrowserToolsetConfigs`, keyed by member name, where a member is one tool in the toolset. Every member is an accepted key, and every key is optional. Wherever a key is absent, that member's defaults apply, so Idris can supply only `scroll` and leave the rest alone.

A misspelled name is another matter. Unknown keys are rejected, because the field set is this toolset version's complete member set. A key such as `scrol`, or the name of a tool that is not a member of this version, is refused rather than ignored.